**`input_transformations` after a model switch**

`input_transformations` is a response field that lists thinking blocks the API dropped from a request. When a conversation moves from Claude Fable 5.2 to a model that can't read its blocks, such as Claude Fable 5.1, each dropped block is listed with this reason:

```text
reason: "model_binding_mismatch"
```

The listing depends on the `thinking-binding-controls-2026-08-01` beta header being sent with the request. The request succeeds despite the dropped blocks.